A junior engineer on a fitness-class app has been asked to write the class that receives events from a native SDK and hands them to the .NET layer. The Zoom plugin's UI Integration Guide for Zoom Video SDK Windows shows the C++/CLI shape for it. A native handler implements the SDK's callback interface, forward-declares the managed `ref class`, and stores the wrapper in a `gcroot` member (a garbage-collector-safe reference) set in the constructor:

```cpp
#include <vcclr.h>
namespace MyLibraryWrapper { ref class ManagedWrapper; }

class NativeEventHandler : public INativeEventListener {
private:
    gcroot<MyLibraryWrapper::ManagedWrapper^> m_managed;
public:
    NativeEventHandler(MyLibraryWrapper::ManagedWrapper^ wrapper)
        : m_managed(wrapper) {}

    void onEvent(int eventCode, const wchar_t* message) override {
        MyLibraryWrapper::ManagedWrapper^ wrapper = m_managed;
        if (wrapper) {
            wrapper->FireManagedEvent(eventCode, gcnew String(message));
        }
    }
};
```

The SDK calls each callback on a background thread. The callback copies the member into a local `ManagedWrapper^` handle, which prevents collection during the callback, checks that it is non-null, and only then calls a method on the wrapper.